`claude plugin validate` gained two kinds of output in Claude Code 2.1.333. A `Runs` list reports the commands and servers named by a plugin's or marketplace's own files. With `--json`, the output also includes the names that a mod (code belonging to a plugin) registers, and it marks calls that may register other names.

```
claude plugin validate
claude plugin validate --json
```